A financial advisor who wants Claude to work from Zocks' structured meeting intelligence can add a marketplace plugin of seven skills made for that data alone. Those skills will not accept substitutes. If the Zocks MCP connection is missing, they decline to run, even when the advisor offers uploaded transcripts or has a different connector in place. The plugin with this requirement is called Zocks Advisor Intelligence.